What permissions will Anthropic's access roles hold on my bucket? For an Amazon S3 bucket used as customer-owned storage with Enterprise Frontier Safeguards (beta), you can answer that before deploying anything. Each role's complete policy, with all actions and conditions listed, is written in the setup file. That file comes as either a CloudFormation template or a Terraform file, and you get it from the Claude Console step called **Create in AWS**. Review it first, then run it.